**Q: My script merges the host patterns from each agent proxy rule update into a running list, since I assumed updates are diffs. Why is my list too long?**

The updates are replacements rather than diffs. An agent proxy rule decides what happens to a Claude Code session's outbound requests that match it, and an update replaces everything the rule matches and does. The host name patterns in an update event are therefore the rule's complete set after the update. Overwrite your stored list each time instead of appending to it.

The Compliance API activity feed (`GET /v1/compliance/activities`) reports rule changes under three types: `ccr_agent_proxy_rule_created`, `ccr_agent_proxy_rule_updated` and `ccr_agent_proxy_rule_deleted`.

```
GET /v1/compliance/activities?activity_types[]=ccr_agent_proxy_rule_updated
```